# Decision guide: when something is still using a Claude Code worktree or session

A worktree is a separate working copy of a repository that a Claude Code session can be isolated in. Claude Code sometimes keeps a worktree, or reports that a conversation is already running, because something else is attached to it. The right move depends on what that is.

**Is the worktree kept because of running work, teammates or ownership?** These messages all begin with `Worktree kept:`.

- `Worktree kept: a <kind> is still running`
- `Worktree kept: teammates that started there`
- `Worktree kept: this session doesn't own it`

All three have the same way out. If you want to leave the worktree now, ask Claude to exit it without removing it. A request such as "Exit this worktree, but leave it in place" expresses that.

**Is a disk or folder mounted inside it?** The wording is `is mounted in the worktree` or `has something mounted at`. Here you act on the mount yourself: unmount the disk or folder that sits inside the worktree, then repeat what you were doing.

**Is a background session holding the conversation?** This case concerns the session rather than the worktree. After `/resume` in agent view, Claude Code shows `running in a background agent`. Choose by what you need. To continue the work where it already runs, use that background session. To resume the conversation as you first intended, stop the background session and try again.

| What is attached | Your action |
| :- | :- |
| Running work, teammates, or ownership elsewhere | Ask Claude to exit without removing the worktree |
| A mounted disk or folder | Unmount it, then retry |
| A background session | Use it, or stop it and retry |